**Adapting the sandbox chart to your kind of cluster**

Kinds of Kubernetes cluster differ, and the `cma-sandboxes` Helm chart in anthropics/anthropic-cli routes all of those differences through one setting. To see a filled-in configuration for your cluster type, open the matching values file in `examples/`, which has one per platform. To see how the differences are applied, read `templates/_helpers.tpl`. The setting that drives the choice is named `platform`.